**Annotated template: the shortlist page of a Claude API cost review**

A cost review of a Claude API application presents a shortlist of levers, the changes that could reduce spend. This template gives the fields and explains what belongs in each.

```text
Shortlist (ranked by savings ceiling, not application order)
1. <lever>: <ceiling> | evidence: <profile data>
2. <lever>: <ceiling> | evidence: <profile data>
List stops here because: <reason>
Status of figures: planning numbers, not results
```

**Heading.** A savings ceiling is the most a lever could save, and it sets the rank. The label matters because readers tend to take a numbered list as a work order. Application follows a different sequence: free wins such as prompt caching first, then tradeoffs such as effort and model choice.

**Evidence.** Every number is paired with the part of the token profile that supports it.

**Stopping point.** Validating a lever takes an eval cycle, which costs approved API runs and engineering effort. A lever whose ceiling is a small fraction of the bill, or too small to repay that validation, doesn't earn one. Expect most levers to fall below the line on any single workload, and say where the line is.

**Status.** Ceilings and expected savings exist to plan and rank. The results arrive later, as measurements taken when each change is validated on the project's own workload.

**When no rows qualify.** With a small bill, the numbered lines may all be empty. Write "Nothing here is worth changing" and keep the profile evidence. That outcome is a successful review and needs no filler recommendation.